Every hour, Jun's Claude Code work stops for another browser login. He asks the administrator, Farah, who finds that the company's older login system can't hand out the tokens that would renew a session in the background.

Those are refresh tokens. When an identity provider (IdP) can't issue them, developers using a Claude apps gateway re-run the browser login whenever their session expires. To keep that from happening every hour, Farah raises `session.ttl_hours` in `gateway.yaml` to `8` or `12`, for example `session.ttl_hours: 8`.

The change has a cost that she should weigh first. A user who is disabled in the IdP keeps gateway access until the longer time to live (TTL) elapses, so a value of `12` leaves a wider gap than `8`. Jun still logs in through the browser when the longer session expires.